**Q: A colleague said people have done over a hundred thousand reconciliations in QuickBooks through Claude. Is that right? I'm new to this, so what is a reconciliation anyway?**

A: Your colleague has it right. Anthropic reported on December 8, 2026 that QuickBooks in Claude customers had completed more than 120,000 reconciliations. A reconciliation is the monthly task of matching a business's books to its bank activity, and Anthropic described it as work that depends on accuracy. With the QuickBooks in Claude plugin, which was built in partnership with Intuit, a business owner can ask Claude to reconcile accounts against bank statements and then review and approve changes before they are saved.